**CA revocation on an MCP tunnel**

Revoking a certificate authority (CA) on a Claude Enterprise MCP tunnel makes requests fail immediately on any install still using it, until an Owner adds it again or you replace it. Before revoking, print the CA fingerprint of each install of the tunnel, including stopped ones and any that share a cluster or host. Use each install's own name and cluster context on Helm, or its own deployment directory on Docker Compose. An added host uses its first host's CA. Research preview tunnels need release 3.0.0 or later.